A weather-data connector that Hana wrote as a Model Context Protocol (MCP) server needs each user's API key for an outside service. Her first draft pops up a text box in the client labelled "Paste your key here".

That draft breaks an MCP rule. Elicitation, the feature by which a server asks the user for information through the client, has a form mode and a URL mode. Servers MUST NOT use form mode to request sensitive information such as passwords, API keys, access tokens or payment credentials. They MUST use URL mode for those interactions, because form data is exposed to the client and such secrets must not pass through it.

Hana should set `mode` to `"url"` and direct the user to an external URL for the key. Her server may send that request only to clients that support URL mode.